People who build Model Context Protocol (MCP) servers, the programs that provide context, or MCP clients, the components that connect to those servers and obtain context from them, have a project devoted to tooling for that work: the MCP development tools. One of these tools, published at github.com/modelcontextprotocol/inspector, is called the MCP Inspector.